For the lunch rush, a food-truck ordering assistant has a "just answer, don't ponder" switch. Its C# backend implements the switch by sending `ThinkingConfigDisabled`, the Anthropic C# SDK class that turns off Claude's thinking. The owner now wants to try a newer model and asks whether the switch will keep working.

It will not work on Claude Opus 5.6, Claude Sonnet 5.6 or Claude Opus 5.5. Thinking is always on for those three models, and `ThinkingConfigDisabled` returns a 400 whichever effort level accompanies it. There the switch has to adjust `OutputConfig.Effort`, the setting that controls thinking depth, and leave `Thinking` omitted or set to `ThinkingConfigAdaptive`.

Claude Opus 5 is more permissive, with one condition. It accepts `ThinkingConfigDisabled` only when effort is `high` or lower. Combining it with `xhigh` or `max` on Opus 5 produces a 400.